The Claude Academy tutorial "Can you trust what AI tells you?" opens with a familiar experience: you ask an AI a question, and the reply arrives confident, well-organized and maybe even cited. The video does not treat those qualities as settling the matter. After describing such a polished answer, it still asks whether you can trust it, and the rest of the 5-minute video works through that question.